# First-Day Checklist for a New Claude Pro Subscriber

A few minutes of orientation show a new subscriber to the Claude Pro plan where the useful account details are.

- [ ] **Find the weekly reset time.** Go to Settings > Usage to see when the weekly usage limit next resets. The day and time are assigned to your account and stay fixed. They are not calculated from your subscription start date or from when you begin using Claude, and you get the full weekly allowance in every cycle.

- [ ] **Learn what a limit reset does.** If you have one, it can bring your five-hour session limit or your weekly usage limits back to full.

- [ ] **Set up a Claude profile, if you want one.** Profiles are a beta feature. As a Pro subscriber you can create one, choose a username, and add artifacts you've made to it. Availability has a regional exception: public profiles aren't offered in all regions.

- [ ] **Note where pricing is published.** The current Pro price for your region appears at claude.ai/upgrade and in your mobile app store. Return to one of those places when you need an up-to-date figure, since price and plans are subject to change at Anthropic's discretion.